**Worked example: moving a PHP script from the Claude API to Amazon Bedrock**

A script built on the Anthropic PHP SDK currently sends its request with `model: 'claude-opus-5-6'` through the standard client. The team wants to run it on Amazon Bedrock through the SDK's Bedrock class, `Anthropic\Bedrock\MantleClient`.

First, the model has to be reconsidered. Claude Opus 5.6 is not offered on `MantleClient`, and neither are Claude Sonnet 5.6, Claude Fable 5.2 or Claude Mythos 5.2. The team picks Claude Opus 5.5.

Second, the ID changes shape. On Bedrock, `anthropic.` goes in front of the model name, which gives `anthropic.claude-opus-5-5`.

Third, the SDK version is checked against the model. Releases of `anthropic-ai/sdk` from 1.0.0 onward send API version `2026-10-21`. Bedrock takes it only for Claude 4.7 and later, and Claude Opus 5.5 falls in that range, so no pin is needed. Had the team chosen a model that predates Claude 4.7, it would have stayed on 0.x by running `composer require "anthropic-ai/sdk:^0.61"`.

After `composer require aws/aws-sdk-php`, which the client needs in order to read AWS credentials from the environment, the script looks like this:

```php
use Anthropic\Bedrock\MantleClient;

$client = new MantleClient(awsRegion: 'us-east-1');

$message = $client->messages->create(
    model: 'anthropic.claude-opus-5-5',
    maxTokens: 16000,
    messages: [
        ['role' => 'user', 'content' => 'What is the capital of France?'],
    ],
);

foreach ($message->content as $block) {
    if ($block->type === 'text') {
        echo $block->text;
    }
}
```